**The Permissions page of the Claude in Chrome extension**

The Permissions page is part of the extension settings in Claude in Chrome (available on paid plans). It lets you do three things:

- Review which sites have "always allow" status, meaning ongoing permission for Claude to act, under **Your approved sites**
- Revoke permissions for specific websites
- See your permission history